**Q: I've shipped a few agent projects, and evaluation always drags on. How long did Freedom Forever take to get from testing to production with Claude Agent SDK?**

Two durations appear in Anthropic's case study of the solar installer. Developing and testing its web automation benchmark, which compared agent frameworks on mock permit-submission sites, took Freedom Forever about three weeks. The company launched its first production agents two weeks later. Freedom Forever had explored alternatives, including building applications with other agent frameworks, and it found Claude Agent SDK the easiest to build on. The core agent loop required little custom work, and the SDK handled most of the underlying complexity out of the box.